# Review of a draft bug report for the Claude Desktop Code tab

A developer hit a failure in the Code tab, the part of the Claude Desktop app that runs Claude Code, and asked a teammate to check this draft before posting it on GitHub:

> The Code tab gives me some kind of error. I pasted a chunk of my logs below but haven't read them.

**Comment 1: confirm the destination.** GitHub Issues at https://github.com/anthropics/claude-code/issues is for problems that also reproduce in the standalone `claude` CLI. Try the same task in your terminal. If it fails there too, you can search the tracker for the problem or file a bug.

**Comment 2: the version and platform are missing.** A Claude Desktop problem report should state your desktop app version and your operating system. The draft gives neither.

**Comment 3: quote the error.** "Some kind of error" needs to be replaced with the exact error message.

**Comment 4: keep the relevant logs.** Logs are the fourth expected item, next to the app version, operating system and error text. To get them as a zip file, open **Help > Troubleshooting** in the desktop app and select the item that starts with **Show Logs**.

**Comment 5: read before posting.** The draft admits that the pasted logs are unread. Claude Desktop log excerpts can include file paths and other details from your environment, so review them before they go into a public issue.